**Q: My live Zoom transcripts keep drifting between languages halfway through a call. I assumed that naming the language in the handshake was enough to pin it. Isn't it?**

Naming it is only half of the fix. According to the `zoom-rtms` skill in the partner-built Zoom plugin (GitHub repository anthropics/knowledge-work-plugins), the March 2026 protocol changes to Zoom Realtime Media Streams (RTMS) added two fields to transcript media handshakes: `src_language` and `enable_lid`. LID stands for Language Identification, and it is enabled by default. For fixed-language transcription without automatic language switching, the skill says to use `src_language` together with `enable_lid: false`. It lists this under "Transcript language drift" in its table of critical gotchas.